**It works on my laptop but not on my phone**

Ahmed, a veterinary clinic's part-time developer, built a way for Claude to check the appointment calendar. It runs on his laptop and works in the Claude desktop app. When he opens Claude on his phone or in a browser, the calendar isn't available.

What he built is a local MCP (Model Context Protocol) server. A local server runs on one person's computer, where Claude Code or the Claude desktop app can use it. Chat on the web or on a phone can't.

For those, Ahmed needs a remote MCP server, which is hosted on the internet. Hosting takes a little more work up front. The server must be reachable over the public internet on the standard HTTPS port (443), and it needs a sign-in before real users connect.